**Q: I thought Claude Haiku 5.5 was just $0.10 per million input tokens. Does that hold when I send it really long documents?**

That rate applies to prompts up to 100,000 tokens. Claude Haiku 5.5 has two price tiers on the Claude API, set by prompt length, and every rate is five times higher for prompts over 100,000 tokens. In USD per million tokens:

| Rate | Up to 100,000 tokens | Over 100,000 tokens |
| :-- | :-- | :-- |
| Base input | $0.10 | $0.50 |
| 5-minute prompt cache write | $0.125 | $0.625 |
| 1-hour prompt cache write | $0.20 | $1 |
| Cache hit | $0.01 | $0.05 |
| Output | $0.50 | $2.50 |

The output rate rises with prompt length too, so estimate both input and output at the tier your prompt falls into.